# The sentry-autofix quickstart: an agent that answers production errors

Claude Managed Agents are agents that Anthropic runs for you, with server-side sessions, sandboxed tools and an event stream that your app consumes. The anthropics/claude-quickstarts repository pairs them with the error tracker Sentry in the directory `managed-agents/sentry-autofix`, under the title "Sentry × Claude Managed Agents: fix production errors with a pull request". Its job is to turn a newly reported Sentry error into a pull request.

The work happens inside one Managed Agents session. Through the Sentry MCP server, the session reads the error's stack trace together with the root cause analysis from Seer, Sentry's AI feature. It then reproduces the bug by writing a failing test in a clone of your repository, fixes the code, and opens the pull request.

Seer is not guaranteed to be there. You need a Sentry organization to run the quickstart, but Seer is a paid add-on. When it is missing, the agent has only the stack trace to go on, and it states that in the pull request.

Around the agent sits a host server of about 600 lines of TypeScript, made of four parts:

- a route that receives webhooks;
- one `sessions.create` call for each Sentry issue;
- a loop that answers the single custom tool the agent has;
- a helper for logging in to Sentry with OAuth.

So that there is something to practice on, the quickstart ships `demo-app/`, a small checkout service written with Express. It contains a real bug: any cart that has no coupon code gets a 500 response.